**Q: One of our teams calls Claude through bedrock-runtime and another uses the Google-managed offering on Google Cloud. What PDF options does each have?**

Both teams have the same options. On Amazon Bedrock (bedrock-runtime) and on Claude Models on Google Cloud (Google managed), PDF support is available for all models through the Messages API, and only with base64 sources. A base64 source puts the encoded PDF directly in the request, in a `document` block whose `source` has `"type": "base64"`, `"media_type": "application/pdf"` and the encoded content in `data`.

Keep the Google-managed offering distinct from Claude Models on Google Cloud (Anthropic managed). The Anthropic-managed one offers PDF support through both the Messages API and Managed Agents, with no base64-only condition listed.